A songwriter is about to send a demo around and asks a practical question: if he registers the recording somewhere first, what exactly does he end up holding?

With spArxx.io, a blockchain timestamping connector in the Claude marketplace, the answer is a timestamp. spArxx.io describes that timestamp as "your independently verifiable record of having registered it first." It presents itself as a tool for human creators to register and protect what they brought into existence, which covers a person recording his own song.

"Independently verifiable" refers to where the record is anchored. Every timestamp anchors to the Polygon blockchain, and spArxx.io says that checking it requires no trust in spArxx.io beyond the public chain itself. Once connected, the songwriter's AI can register the timestamp during a conversation and retrieve the receipt afterward.